A command-line program that streams from the Claude API should show the reply while it is being generated. The recommended practice in TypeScript is to always flush output: take every incremental chunk of text that the Anthropic SDK's stream delivers and hand it straight to `process.stdout.write()`.

```typescript
// stream was created with client.messages.stream(...)
for await (const event of stream) {
  if (event.type === "content_block_delta" && event.delta.type === "text_delta") {
    process.stdout.write(event.delta.text);
  }
}
```

Written this way, each chunk reaches the terminal right away.